**For an audit report I need each workspace cap next to the organization's number. Is that two calls to the Rate Limits API plus a merge?**

One call covers it for overridden limiters. In the default response of `/v1/organizations/workspaces/{workspace_id}/rate_limits`, every limiter includes `org_limit`, the organization-level value for that same limiter:

```json
{
  "type": "input_tokens_per_minute",
  "value": 500000,
  "org_limit": 10000000,
  "source": { "type": "workspace" }
}
```

Here the workspace's override is 500000 and the organization's value is 10000000. Handle the empty case in your report: `org_limit` is `null` if the organization has no configured limit for that limiter type, so check for it before comparing or dividing. The default response lists overrides only, so limiters that the workspace inherits don't appear in it.